Stable status and ZDR (zero data retention) eligibility both apply to the Claude Messages API tool loop with thinking, the two-request exchange in which Claude returns a `thinking` block and a tool call and your code sends them back with the tool's result. The eligibility has an exception attached: restrictions apply to Covered Models.